# Design note: making the gateway sign-in the only Claude Code credential

**Context.** A Claude apps gateway is self-hosted by an organization, and developers sign in to it with corporate SSO. This note covers how that sign-in interacts with other credentials in Claude Code.

**Behavior once signed in.** Cloud provider credentials ordinarily come first in Claude Code's credential order, applying whenever `CLAUDE_CODE_USE_BEDROCK`, `CLAUDE_CODE_USE_VERTEX`, or `CLAUDE_CODE_USE_FOUNDRY` is set. A developer signed in to a Claude apps gateway is the exception. Their model requests carry the gateway token in place of every credential in the order, even with one of those variables set.

**Requiring the gateway.** A session relies on the gateway sign-in alone when three conditions all hold:

1. It was started from a terminal or IDE.
2. The machine's managed settings set `forceLoginMethod` to `"gateway"`, or set `forceLoginGatewayUrl`.
3. No cloud provider is selected through a variable such as `CLAUDE_CODE_USE_BEDROCK` or `CLAUDE_CODE_USE_VERTEX`.

```json
{
  "forceLoginMethod": "gateway"
}
```

**Versions.** This needs Claude Code v2.1.261 or later. A machine whose managed settings contain only `forceLoginGatewayUrl` needs v2.1.265 or later.

**Outside this design.** Two setups follow their own rules:

- Cloud sessions always authenticate with the user's subscription credentials. Adding `ANTHROPIC_API_KEY` or `ANTHROPIC_AUTH_TOKEN` to the cloud environment does not override them.
- When an organization has users sign in to its LLM gateway with a company account, that sign-in replaces every credential ranked below cloud provider credentials, from `ANTHROPIC_AUTH_TOKEN` down to the `/login` subscription.